**XML parsing errors in the RAG guide's recorded evaluation**

The recorded end-to-end evaluation in the Claude Cookbook guide "Retrieval augmented generation" (July 2, 2024) occasionally logged an XML parsing error while working through its 100 questions. One such line read:

```
ERROR:root:XML parsing error: mismatched tag: line 9, column 182
```

The error did not end the run. The progress bar advanced and the evaluation went on to the next question. That run used Claude 3 Haiku to generate answers and Claude 3.5 Sonnet as the judge, whose verdicts are written in XML.